Ingrid's manager sees no reason to budget time for managing an agent's conversation length. "The model takes in so much text already. Just put everything in."

The Claude Cookbook memory notebook, published May 22, 2025, gives the context window of the Claude 4 family as 200k tokens and names four challenges that remain at that size. Long conversations or complex tasks can exceed the available context. Processing large contexts is expensive, because attention mechanisms scale quadratically. Similar tasks across conversations require the context to be re-explained every time. And when the context fills up, earlier important information gets lost.

Ingrid can answer with two features. Claude's memory tool (`memory_20250818`) lets Claude write down what it learns for future conversations. Context editing keeps long sessions manageable with the strategies `clear_tool_uses_20250919` and `clear_thinking_20251015`, the latter requiring thinking to be enabled.